**Which MCP Inspector client to use for scripting**

Scripted calls against an MCP server go through the MCP Inspector's CLI client, because the web and TUI clients carry none of the scripting surface. After `mcp-inspector --cli` and a target, a CLI-only group of flags selects what gets invoked. It consists of `--method`; the tool flags `--tool-name`, `--tool-arg`, `--tool-args-json` and `--tool-metadata`; the prompt flags `--prompt-name` and `--prompt-args`; the event flags `--event-name` and `--event-arg`; and `--uri`, `--cursor`, `--log-level`, `--metadata` and `--rename`.